**Changing a verdict under a condition in Claude Approvals**

A rule that asks for two people, but only one on a small pull request, needs a conditional verdict. Claude Approvals provides it through the `override` list in `.claude/approvals.yml`:

```yaml
verdict: { claude: comments, seats: 2 }
override:
  - { if: "pr/diff_lines <= 20", verdict: { seats: 1 } }
```

Order matters, because the topmost entry whose mandatory `if` holds is the one used. Only the written `verdict` fields change, with `seats` swapped entirely. An entry may carry `reuse` or `findings`, each substituting the rule's full value, and must have at least one of those three keys. It may add `purpose`, or `use` to copy `verdict` and `findings`.